A team building a log-analysis service plans one long-lived script that prints findings in small batches for as long as it runs. They assume that each batch starts with a fresh output allowance.

With async tools in Claude Managed Agents (beta), where the agent starts scripts that make its tool calls, that assumption fails. The limits on a script's output and on its calls' results count over the script's whole life. Many small batches from one script add up against the same limit, so the team should plan for the script's total output and total call results.

Turning on async tools doesn't raise the ceilings either. The value of every limit stays the same, with one exception: the time limit for a call that becomes an MCP Task.